# How to Set Up a Transcribing Bot with the Zoom Video SDK for Linux

These steps use calls from the singleton-hierarchy guide in the video-sdk skill of the partner-built Zoom plugin (anthropics/knowledge-work-plugins). They assume that `video_sdk_obj`, the `IZoomVideoSDK` singleton, is initialized and has joined a session.

**1. See who is present.** User objects of type `IZoomVideoSDKUser` form Level 3 of the hierarchy and are reached through the session. The list from `getAllUsers()` is read with `GetCount()` and `GetItem(i)`.

```cpp
IZoomVideoSDKUser* myself = video_sdk_obj->getSessionInfo()->getMyself();
IVideoSDKVector<IZoomVideoSDKUser*>* users = video_sdk_obj->getSessionInfo()->getAllUsers();
```

**2. Adjust settings.** Three settings helpers cover audio, video and share. The audio one sets microphone and speaker volume.

```cpp
IZoomVideoSDKAudioSettingHelper* audioSettings = video_sdk_obj->getAudioSettingHelper();
audioSettings->setMicVolume(volume);
audioSettings->setSpeakerVolume(volume);
```

For video, `getVideoSettingHelper()` returns an `IZoomVideoSDKVideoSettingHelper` that accepts `setOriginalSizeMode(true)`. For share, `getShareSettingHelper()` returns an `IZoomVideoSDKShareSettingHelper`.

**3. Implement the callback.** Transcription messages are delivered to `onLiveTranscriptionMsgInfoReceived()` in the delegate, the object that implements SDK callbacks.

**4. Check permission and start.** The Live Transcription Helper provides real-time speech-to-text. Its check, `canStartLiveTranscription()`, returns a boolean.

```cpp
IZoomVideoSDKLiveTranscriptionHelper* trans = video_sdk_obj->getLiveTranscriptionHelper();
bool canStart = trans->canStartLiveTranscription();
if (canStart) {
    trans->startLiveTranscription();
}
```

**5. Choose the spoken language.** `setSpokenLanguage()` takes a language ID, which comes from an entry in the list of available languages. This example picks the first entry.

```cpp
IVideoSDKVector<ILiveTranscriptionLanguage*>* langs = trans->getAvailableSpokenLanguages();
trans->setSpokenLanguage(langs->GetItem(0)->getLTTLanguageID());
```

**6. Stop.** A call to `trans->stopLiveTranscription()` ends the transcription.